**Active Claude Code sign-ins per user in Claude for Government**

Claude Code sign-ins in Claude for Government, where Claude Code is in early access, are limited to six active at once for the same user. When a user with six active sign-ins completes a new one, the sign-in closest to expiring ends. Claude Code then asks for a new sign-in where that one ended, and the user starts it with `/login` at the Claude Code prompt.